When an agent on self-hosted Claude Managed Agents runs a shell command or uses a file tool on Kubernetes, the call is carried out by a worker in a sandbox pod dedicated to that session. Pods are handed out one per session by a component called the dispatcher, which polls the server to learn what work is waiting. Both the dispatcher and the pods are found in the `cma` namespace, and the Helm chart responsible for them is `cma-sandboxes`.